An archive of a Claude Managed Agents session comes with two warnings. The action can't be reversed, and the session can lose its files once it is archived. The choice arises after fixing an agent flagged by risk detection, when every existing session needs attention because it still has the tools that it started with. Updating a session's tools is the alternative to archiving that session.